Scientific use of the Model Context Protocol (MCP) raises needs that touch other working groups (WGs). Large files such as input datasets, meshes and geometry point to the File Uploads WG. Big, hierarchical sets of tools, which scientific servers often expose and which call for more organization than a flat list, point to the Progressive Disclosure WG. Publishing and finding servers for shared scientific software and datasets overlaps with registry metadata and points to the Registry WG. All three appear as related groups of the MCP Scientific Computing Interest Group.